**Q: I cover a strange mix of names: software, a couple of retailers, some industrials. Does Anthropic's earnings-preview skill just apply one generic operating checklist to all of them?**

It doesn't. The earnings-preview skill in the `anthropics/financial-services` GitHub repository lists operational metrics by sector, to be watched before a company reports. For Tech/SaaS (software as a service), it names ARR (annual recurring revenue), net retention, RPO (remaining performance obligations) and customer count. Retail gets same-store sales, traffic and basket size. For Industrials, the list is backlog, book-to-bill (orders received relative to amounts billed) and price vs. volume. These sit in a "what to watch" framework that Claude is told to make specific to each company, next to financial metrics such as revenue and margins.